Long-term preservation of model weights is a commitment Anthropic has made, alongside other measures, to soften the impact of retiring Claude models. Anthropic retires models to ensure capacity for new releases and admits three downsides: users who value a specific model must migrate, researchers lose access for ongoing and comparative studies, and retirement introduces safety- and model welfare-related risks. It hopes to make past models publicly available again at some point.